A pull request may receive a comment in place of a review when the organization's budget is exhausted or nearly so. The cause can be an empty usage credits balance, a used-up organization monthly spend limit for usage credits, or a used-up monthly limit on the review service itself. The remainder doesn't have to reach zero: an amount below the expected cost of one review is enough for Claude Code Review to skip it.